An analytics team keeps a dozen how-to guides for its data pipeline in GitHub, some with helper scripts. The developer setting up a maintenance agent wonders how it will know which guide applies to a job, and whether she must rewrite the guides she had previously uploaded to Claude Platform.

Claude Managed Agents treats such guides as repository skills when they sit in `.claude/skills/<skill-name>/` of a repository mounted with the `github_repository` resource in a cloud sandbox. For each skill discovered at session start, the agent sees three things: its name, its description and its path in the sandbox. When a task matches, the agent reads that skill's `SKILL.md`, plus any scripts or resources the skill ships.

No rewrite is needed, because the `SKILL.md` format is the same as for custom skills uploaded through the Skills API.